vidIQ's listing in the Claude marketplace states that the connector lets Claude analyze connected channels with YouTube Analytics. The analysis is described as applying to channels that are connected. The same listing says that Claude can manage competitor watchlists through vidIQ. Both capabilities belong to the creator intelligence and content workflows that vidIQ offers Claude across YouTube, Instagram and TikTok.